**How to refresh the owner baseline in claude-plugins-community**

The `owner-liveness-sweep` action in the anthropics/claude-plugins-community repository compares marketplace owners against `.github/owner-baseline.json`. That file maps each lowercased owner login to the GitHub account id it resolved to when first recorded. As marketplace entries come and go, the file needs updating.

1. **Look for the two info-level findings.** `unbaselined` marks a live owner missing from the baseline, a normal result after new entries merge. `baseline_orphans` marks baseline owners whose entries have left the corpus. The `refresh` mode clears both.

2. **Resolve any `identity_changed` finding first.** That finding means a login now resolves to a different account id than the one recorded. While one is present, `refresh` refuses to run. Resolve it by reviewing the affected entries.

3. **Run the script from the repo root.**

```bash
MARKETPLACE_PATH=.claude-plugin/marketplace.json \
BASELINE_PATH=.github/owner-baseline.json \
MODE=refresh \
bash .github/actions/owner-liveness-sweep/scripts/sweep.sh
# then open a PR with the updated baseline
```

4. **Know what will change.** A refresh is an additive-only update. It adds the unbaselined live owners and prunes the orphans. An account id already recorded in the baseline is never rewritten.

5. **Open a PR with the updated baseline.** The pull request carries the new version of `.github/owner-baseline.json`.